The three levers of organizational transformation with AI, as Claude Academy's "Building AI-fluent organizations" describes them, work as one system for leaders who are building a culture of AI fluency. Those levers are people's mindsets, the AI-related skills they can bring to complex tasks, and their access. The resource presents them as connected parts of that single system.